**Q: New to this. Can I call `sqrt()` or `round()` in the demo calculator from the Claude Cookbook tool evaluation notebook?**

No. The Python `calculator` tool in the "Tool evaluation" notebook (September 10, 2025) does not support `round()`, `int()`, `floor()`, `cos()`, `sin()`, `sqrt()` or the `math` module. It evaluates the expression with builtins emptied:

```python
result = eval(expression, {"__builtins__": {}}, {})
```

This use of `eval` is for demonstration; in production, use a safer alternative such as a math expression parser. In the sample report, with the notebook's model set to `claude-sonnet-4-6`, the agent flagged these gaps. It recommended adding common trigonometric, rounding and square root functions, or supporting a library like Python's `math` module for scientific calculations.